A genealogy service lets customers hand an agent a great-grandparent's name and wait while it searches census indexes, ship manifests and parish registers. Since the switch to Claude Fable 5.1, customers write in to ask whether the search froze, and the closing message often describes only the final register it opened.

This pattern matches the model's default behavior. Claude Fable 5.1 writes fewer user-facing updates during long tool-calling turns than Claude Fable 5 does, and the gap widens at higher effort and in longer tool chains. A records search with many steps is such a chain. The developer should check that the client requests progress updates through `thinking.display`, strip any prompt lines that discourage narration, and, if updates are still sparse, add a short system prompt line asking for brief updates and a recap of the whole task.